**Making Claude Code compact earlier**

You can move Claude Code's auto-compaction trigger to an earlier point in the auto-compact window, but not past its default threshold, since larger values stop there. The trigger is a percentage of the window between 1 and 100, and subagents follow it just as the main conversation does. Two conditions matter: it has an effect only where a session compacts before reaching the model's context limit, and for native 1M models running outside cloud sessions the default window becomes 1M. The environment variable for this is `CLAUDE_AUTOCOMPACT_PCT_OVERRIDE`.

```json
{
  "env": {
    "CLAUDE_AUTOCOMPACT_PCT_OVERRIDE": "60"
  }
}
```